Menus in one Okta admin console may not match those in another, because navigation depends on the console version and on how the org is configured. The work for Claude API Workload Identity Federation can still follow a common sequence. An administrator makes an **API Services** app integration and sets up its client authentication, then sets the audience, grants a scope and creates an access policy. Custom claims come last and are optional. These six steps are just one way of configuring Okta, so the choices made should agree with company guidance and security practices.